The Tableau plugin for Claude includes three listing tools for jobs, users and projects, plus one token tool:

- `list-jobs`
- `list-users`
- `list-projects`
- `get-oauth-token`

All four appear among the 24 tools shown on the plugin's page in the Claude marketplace. Tableau makes the plugin, and `get-oauth-token` is the only tool on that page with OAuth in its name.